"Measuring AI Fluency at Your Organization" is an Anthropic webinar that was scheduled for October 13, 2026, from 12:00 to 12:45 PM PT. Anthropic billed it as a practical look at how to measure AI Fluency across an organization, given by Kristen Swanson, who holds the title Head of AI Fluency at Anthropic. The billing named three things the session would address: what to look at beyond usage, how to collect it without a huge lift, and what good looks like.